The Admin role is the condition for managing workspaces from the Claude Console on Claude Platform on AWS. With that role, a person can create a workspace, update it or archive it there. The Claude Console is not the only place for this work: the same three operations are available in the AWS Console and through the Admin API, so a team has three ways to manage its workspaces.